League is a medium-sized healthcare company based in North America. It builds the consumer health experiences that health plans and providers put in front of their members. According to Anthropic's Claude Enterprise case study on the company, League has spent almost 12 years on this work, producing benefits navigation, care programs and member apps. These products run on protected health information and serve organizations that answer to regulators.